# Design note: routing Claude Code errors on gateway and Bedrock setups

A help desk that supports Claude Code through a Claude apps gateway or on Bedrock can sort tickets by message text. This note proposes four queues.

**Upstream queue (Claude apps gateway sessions).** Four messages are upstream error messages: `upstream rejected the request`, `request too large for this upstream`, `upstream rate limit exceeded` and `all upstreams failed (N attempted)`.

**Request queue.** A gateway session can also show `capability_rejected: prompt_too_long`, which goes with the request errors despite appearing on a gateway session. It joins `Prompt is too long` and `Input is too long for requested model`. Matching on the first phrase also catches `Prompt is too long · the provider said:`, `Prompt is too long · automatic compaction failed:` and `Prompt is too long · compacted`. Two related request errors begin differently and need their own patterns: `Compacted, but the messages alone are still` and `Compacted, but nothing more can be compacted`.

**Network queue.** For streaming responses from Bedrock, the content type that Claude Code expects is `application/vnd.amazon.eventstream`. When a response carries another type, the user sees `Bedrock streaming response has content-type "..."; expected "application/vnd.amazon.eventstream"`, which is a network error. The ticket should record the type shown inside the first pair of quotes.

**Watch queue.** `Waiting for API response · will retry in` indicates that Claude Code is retrying automatically. A ticket with this line moves to the network queue if the message persists.